A legal department that does not yet know where Claude could help can find out by having Claude examine the work already coming in. Pointed at the inbox, the ticket queues and other work, Claude analyzes legal ticket requests so the team can identify tasks it might assist with. Anthropic's Claude for legal adoption roadmap recommends this approach during Phase 1 as the way to solve what it calls the cold start problem.